**How can I tell what command Claude Code built from my wrapper value?**

*I'm new to this. I configured a corporate launcher with some quoted arguments, and I honestly can't tell whether Claude Code split them the way I meant. Is there somewhere to look?*

There are two places. Inside a session, run `/status` and read the Self-exec entry. It displays the launch command that Claude Code resolved from `CLAUDE_CODE_PROCESS_WRAPPER` or the `processWrapper` setting, and it warns you when the running background service doesn't match. From a shell, this prints the same information:

```bash
claude daemon status
```

The shell command still works after you unset the variable, when `/status` drops the entry. Run the check after any deployment, because versions before v2.1.208 ignore the variable and versions before v2.1.210 ignore the setting without an error.